**TypeScript subclass of the Claude browser toolset: where does tab reporting go, and how do I keep callers of my class from having to supply it?**

It goes in the constructor. With the Anthropic TypeScript SDK's beta browser toolset, the required state report is the `browserState` option that you pass to `super`. It's a function returning `tabs`, which lists every open tab with `tab_id`, `title`, `url`, and `active`, and `state_changes`, which covers what changed since the last report. Type your own options as `Omit<BetaBrowserToolsetOptions, "browserState">`, spread them, and fill in `browserState` yourself. `Backend` below is your wrapper around a browser automation library.

```typescript
class MyBrowser extends BetaAbstractBrowserToolset20260801 {
  constructor(
    private backend: Backend,
    options: Omit<BetaBrowserToolsetOptions, "browserState"> = {}
  ) {
    super({
      ...options,
      browserState: () => ({
        tabs: backend.tabs().map((t) => ({
          tab_id: t.id,
          title: t.title,
          url: t.url,
          active: t.id === backend.active
        })),
        state_changes: backend.drainChanges()
      })
    });
  }
}
```